**Revoking one token takes the whole connection with it**

Discarding a single access or refresh token in Claude Platform OAuth (beta) by revoking it also ends the connection it belongs to and that connection's other tokens. Only an access token approved under the deprecated `org:billing_attribution` scope dies alone. Adding `token_type_hint` changes nothing, since it's ignored. The parameter with this reach is `token`. Its alternatives are `connection_id` (an `ocon_` ID, one connection) and `user_profile_id` (a `uprof_` ID, all of the app's connections on that profile). With client authentication, exactly one of the three goes to `https://auth.claude.com/v1/oauth/revoke`.